**Resumable Messages with Bedrock Converse?**

*Our app calls Claude through Converse on bedrock-runtime. Can we turn on resumption there? Does GovCloud change anything?*

Converse won't work for this. Resumable Messages is the beta feature that pauses a long Claude response and finishes it in a later request with a resumption token. On Amazon Bedrock (bedrock-runtime), it is available through InvokeModel only, so calls that need to resume have to use InvokeModel.

AWS GovCloud rules it out on both Bedrock options: Resumable Messages is unavailable there whether you use Amazon Bedrock or Amazon Bedrock (bedrock-runtime). The InvokeModel-only condition is specific to bedrock-runtime, while the GovCloud exclusion covers both.